Scale is the Claude API usage tier with a monthly spend cap of $200,000 USD, which is the highest cap among Start ($500 USD), Build ($1,000 USD) and Scale. The cap is the most that the organization can spend on the API in a calendar month. The Custom tier works differently: it carries no monthly spend cap, and the organization arranges its limits with its account team.